**Effort for the hardest tasks, and moving from 4.7 to 4.8**

For the hardest tasks, Claude Code's changelog pointed users to `/effort xhigh`, while high effort was the default level for the new model. Developers who needed 4.7 → 4.8 migration guidance could find it in the `/claude-api` skill, which also added support for that model. The effort slider's labels, once "Speed" and "Intelligence", became "Faster" and "Smarter". All of this belongs to Claude Code version 2.1.154, the release that introduced Claude Opus 4.8.